Kwame has to move an export configuration to a new schema, and an error would be expensive to reverse. His usual one-line Slack request to Claude feels too thin for this job.

In Claude Tag, where users tag Claude in from Slack, a task whose mistakes are costly to undo deserves more detail, written as constraints. Kwame names the rules the change must respect, the checks that count as verification, and what the work must not touch:

```text
@Claude migrate the export config to the new schema. Hard rules: no behavior change, don't touch the billing module, and every old config key keeps working as an alias. Done means the full test suite passes, not only the export tests.
```

These constraints steer Claude, but they don't prevent it from performing an action. Forbidden actions need controls outside the conversation, such as repository permissions.